**`claude_code.hook_plugin_metrics` (Claude Code OpenTelemetry event)**

`claude_code.hook_plugin_metrics` is one of the events that Claude Code exports through OpenTelemetry (OTel), and its `event.name` attribute is `"hook_plugin_metrics"`. Claude Code logs it when a hook belonging to an official-marketplace plugin emits per-invocation metrics, meaning measurements for a single run of that hook. Teams use the event to monitor how such a plugin behaves, for example its finding rates, costs, and durations, from inside their own observability stack.